**`{"type": "disabled"}`: acceptance by model and effort**

`"thinking": {"type": "disabled"}` asks the Claude Messages API for a response without thinking, and its acceptance varies with the model and with `output_config.effort`.

- Claude Opus 5.6, Claude Sonnet 5.6 and Claude Opus 5.5 always think, and they return a 400 for it at every effort level.
- Claude Opus 5 accepts it at effort `high` or lower.
- Claude Opus 5 returns a 400 when it is paired with `xhigh` or `max`.